**Review notes: enabling the Files API on a Docker Compose deployment of self-hosted Claude Managed Agents**

A teammate proposes turning on the Files API, which is in preview on self-hosted Claude Managed Agents servers, so that clients can upload documents for agents to read. The proposal has three parts:

- File contents go in a bucket, reached with the cloud role already attached to the host.
- The existing proxy stays as it is, with buffering on, a 100 MB body limit and a 5-minute idle timeout.
- The team's own authorization service stays unchanged.

**Bucket access: change requested.** The host's cloud role is the wrong identity for this bucket. Code running in an agent's session could assume that role, which would expose all of the stored files to it. With Docker Compose, give the bucket a dedicated credential and pass that credential to the server.

**Proxy: change requested.** Uploads arrive on `POST /v1/files` and can be both large and slow. The 100 MB limit needs to rise so that 500 MB bodies get through, and a single request must be allowed to run for 50 minutes. Buffering has to be disabled for this route. The 5-minute idle timeout is also too short, because the value must exceed 10 minutes.

**Authorization service: change requested.** The Files API has its own set of actions, each prefixed with `file:`. A deployment that runs its own authorization service must add rules covering them. `file:get` and `file:attach` are two examples of those actions, so rules for these two are a starting point and shouldn't be treated as the whole set.